**Q: We're on `claude-haiku-4-5-20251001`, which has been around a while. Surely cloud sandboxes in Claude Managed Agents have graduated out of beta for a model like that?**

They haven't. Beta status belongs to the feature, and the age of the model doesn't change it. A cloud sandbox is the isolated Linux container that a session gets when its environment is configured with `type: cloud`, and Claude Managed Agents ships these sandboxes as a beta on every model that supports them. That covers `claude-haiku-4-5-20251001` and `claude-opus-4-5-20251101` just as it covers `claude-sonnet-5-6`, `claude-opus-5-6` and `claude-fable-5-2`. Whichever supported model your agent runs, you are using a beta feature, and it requires the beta header `managed-agents-2026-04-01`.